**`mcp_server_errors` in Claude Code**

`mcp_server_errors` is a field of the `system/init` event in Claude Code runs that use `--output-format stream-json`. If Claude Code skips an entry supplied through `--mcp-config`, it also reports the skip in this field. A script can read it to detect that a Model Context Protocol (MCP) server never loaded.